**Q: When I run `/regulatory-legal:customize`, how do I find out what I'm able to change? I don't remember everything I entered during setup.**

You don't need to remember it. After reading your config, the customize skill of the regulatory-legal plugin (in Anthropic's claude-for-legal repository) has Claude lay out a grouped map of your profile, with a one-line summary of the current value for each group. There are nine groups:

1. Company / who you are
2. Regulators we watch
3. Policy library
4. Materiality threshold
5. Gap response process
6. Feed configuration
7. People
8. Workflow
9. Integrations

Claude is then instructed to ask what you would like to adjust. You can pick one of the groups or describe the change in your own words.